A bike-share company already describes its "damage report" record in the OpenAPI spec of its public API. A developer wants Claude to turn riders' messages into that same record, and he notices this line in the definition he is about to reuse:

```json
"dock_id": {"type": "string", "nullable": true}
```

A schema taken from an OpenAPI spec can be sent as raw JSON to Claude's structured outputs, the feature that makes a response follow your JSON schema. The `nullable` keyword has to go first, though: it belongs to OpenAPI and isn't part of JSON Schema. Remove it and any other keyword that JSON Schema doesn't define:

```json
"dock_id": {"type": "string"}
```

This cleanup is in addition to setting `additionalProperties` to `false` on every object and removing unsupported features, which return a 400 error. The finished schema goes in `output_config.format`, on a supported model such as `claude-sonnet-5-6`.